A pharmacy-inventory startup plans to let an autonomous coding agent refactor its stock-forecasting service overnight, running on Claude Opus 5.6 (`claude-opus-5-6`). At the design review, the engineering director wants something firmer than marketing copy: what safety testing did Anthropic run on this model, and what did it decide about deploying it?

Anthropic's system card for Claude Opus 5.6 answers both questions. It is the document that records the model's safety evaluations and deployment decisions, and it is published at https://www.anthropic.com/document/claude-opus-5-6-sonnet-5-6-system-card.

The team links that address in its design document. The system card is easy to confuse with the similarly named system prompt page, which shows the prompt that Claude Opus 5.6 uses on claude.ai and the Claude apps. For safety evaluations, the system card is the one to open.